Session viewer availability in Claude Managed Agents is the same on both supported platforms, the Claude API and Claude Platform on AWS: beta status, for all models. The viewer is the Claude Console page for inspecting a session without writing code, and it is always on. Managed Agents itself requires a beta header, the mechanism that grants access to experimental features before they join the standard API. Its value is:

```
managed-agents-2026-04-01
```